Three Claude models power different parts of a travel-booking site, and one of them is Claude Opus 5, which drafts itineraries. The engineer planning next year's roadmap keeps a calendar of guessed shutdown dates and wants to know how long each model will really stay available.

The "Model deprecations" page on Claude Platform replaces the guesswork. It lists the lifecycle status and retirement commitments for every Claude model, so all three can be checked in one place:

https://platform.claude.com/docs/en/about-claude/model-deprecations

Lifecycle status says where a model stands, and a retirement commitment says how early it could be retired. Claude Opus 5, released July 24, 2026, has the status Active (legacy), with retirement not sooner than July 24, 2027. That date is an earliest bound, so her calendar should record it that way. The model is still available, though Anthropic suggests considering a migration to Claude Opus 5.6, the current Opus model.